Nothing is scheduled, sent or spent by the merchant agent in Claude Commerce Agents; those steps take place in the host's campaign system once a change has been approved. For that reason, Claude is told to point this out at the moment it hands over a change. Drafts, copy changes and budget moves are the changes that get staged for approval, while a review does no more than read campaign figures. These rules come from the `marketing-campaigns` skill in the anthropics/commerce-agents repository.